# How to Make a Bash Hook Read Plugin Settings

These steps follow the plugin-settings skill in Anthropic's plugin-dev toolkit for Claude Code. They produce a hook script that consults `.claude/my-plugin.local.md`, a settings file whose YAML frontmatter sits between two `---` lines.

**1. Set the path and exit if the file is missing.** An absent file means the plugin is not configured, so the hook skips its work with `exit 0`.

```bash
#!/bin/bash
set -euo pipefail

STATE_FILE=".claude/my-plugin.local.md"

if [[ ! -f "$STATE_FILE" ]]; then
  exit 0  # Plugin not configured, skip
fi
```

**2. Extract the frontmatter.** This `sed` command prints the lines between the `---` markers and deletes the marker lines themselves.

```bash
FRONTMATTER=$(sed -n '/^---$/,/^---$/{ /^---$/d; p; }' "$STATE_FILE")
```

**3. Read each field.** `grep` selects the field's line, the first `sed` removes the key, and the final `sed` strips any double quotes around the value.

```bash
ENABLED=$(echo "$FRONTMATTER" | grep '^enabled:' | sed 's/enabled: *//' | sed 's/^"\(.*\)"$/\1/')
STRICT_MODE=$(echo "$FRONTMATTER" | grep '^strict_mode:' | sed 's/strict_mode: *//' | sed 's/^"\(.*\)"$/\1/')
```

**4. Exit if the plugin is disabled.** Any value other than `true` ends the script.

```bash
if [[ "$ENABLED" != "true" ]]; then
  exit 0  # Disabled
fi
```

**5. Use the remaining settings.** Only after both checks pass does the hook act on values such as `STRICT_MODE`, for example by applying strict validation when it equals `"true"`.

The two early exits also form the pattern that the skill calls "Temporarily Active Hooks." They let a user turn a hook on or off through the settings file instead of editing `hooks.json`, since editing `hooks.json` requires a restart. A complete working script ships with the skill as `examples/read-settings-hook.sh`.